Four features of a demand letter are decided matter by matter rather than for the whole practice: tone, compliance period, marking and signer. Other context does live at practice level, in `~/.claude/plugins/config/claude-for-legal/litigation-legal/CLAUDE.md`: house style, risk calibration, the landscape of counterparty types and repeat-adversary patterns, and demand-letter practice such as seed-doc templates, insurance-tender timing and the materiality threshold for creating a matter. Loading that file is step one of the demand-intake skill in Anthropic's claude-for-legal litigation-legal plugin.